**Where it applies, and deleting a bundle, in Claude Tag**

**Where it applies** is the list of places a Claude Tag bundle is bound to. When an Owner or a Claude Tag admin removes a place from that list, the binding is removed. When either role deletes the bundle itself, its credentials are deleted everywhere it applied. Both actions leave memory, routines, and transcripts unaffected, and Claude keeps responding in Slack without that access.